**Fetching per-project activity from the command line**

An administrator who wants per-project activity for a Claude Enterprise organization starts with an API key that has the `read:analytics` scope, stored in the environment variable `ANTHROPIC_API_KEY`. The key travels as a Bearer token, alongside an `anthropic-version` header set to `2026-10-21`:

```bash
curl https://api.anthropic.com/v1/organizations/analytics/projects \
    -H 'anthropic-version: 2026-10-21' \
    -H "Authorization: Bearer $ANTHROPIC_API_KEY"
```

This request covers the new projects experience, not classic projects, and reaches the Claude API's beta endpoint `GET /v1/organizations/analytics/projects`, called Get Project Usage.